A Claude API request with two custom tools can stream the input of the first in fine-grained mode and leave the second on standard buffered streaming, because the choice is made in each tool's definition. Anthropic-provided tools offer no such choice; it exists for user-defined tools alone. The switch is `eager_input_streaming`, set to `true` on the first tool, while the second can state the buffered mode like this:

```json
"eager_input_streaming": false
```